# How removing a workspace changes a telemetry destination's export

In the Claude API, a telemetry destination can carry a workspace list that determines which workspaces' spans it receives. The beta endpoint Remove a Telemetry Destination Workspace takes one workspace off that list:

```
DELETE /v1/organizations/telemetry_destinations/{destination_id}/workspaces/{workspace_id}
```

The word "remove" describes what happens to the list. What happens to the spans depends on the kind of list that the destination uses, and the two kinds give opposite results.

With an `include` list, taking a workspace off the list means that its spans stop going to the destination. An administrator who wants one workspace to stop exporting to an `include` destination makes this call.

With an `exclude` list, the effect is reversed. Once the workspace is off the list, its spans start going to the destination. The same DELETE request that ends an export under `include` therefore begins one under `exclude`.

A third case has no list at all. When a destination's `workspaces.type` is `all`, there is nothing to remove a workspace from, and the Claude API answers the request with a 400 status.

Take a workspace `wrkspc_...` that appears on the lists of two destinations, the first using `include` and the second using `exclude`. Two DELETE calls, one for each destination, leave the first destination without that workspace's spans and cause the second destination to begin receiving them. Each call affects a single workspace on a single destination.